**Leaving a long task to finish**

Closing the window and returning once Claude has finished is an acceptable way to handle a long-running job, according to Anthropic's product guide for Claude Cowork. Monitoring is the alternative for anyone who prefers to keep watch. The choice arises because the running time of a Claude Cowork task varies with its complexity, and some tasks take a while.